**When a provider rejects long scan requests (Claude Desktop on 3P)**

If an inference provider or gateway turns down very long requests, large uploads in Claude Desktop on third-party (3P) can't get through skill scanning, the check for malicious skills and plugins. The reason is that 1 MB of text can exceed 200K tokens, so the scan depends on the 1M-token context window of the scanning model. The scan fails, **Retry** meets the same rejection, and the skill or plugin is marked **Not reviewed**. Versions earlier than 20.10192.0 add a further cost: the previous version of an edited skill is then out of the user's reach.